**Is compaction a one-time thing per conversation?**

*So I compacted a long Claude API chat with compaction on demand, and my `messages` now begins with the summary block. The user kept going and it's long again. Am I stuck, or do I have to start a fresh conversation?*

Neither. With compaction on demand, which is in beta, a conversation that already starts with a compaction block can be compacted again once it grows long again.

The compaction block holds the summary that Claude wrote on the server, and it sits first in `messages` in place of the messages it summarizes. Having one there doesn't rule out another round. As with the first compaction, your application decides the timing by sending a request.